# On-call handoff: a workspace got its first bucket this afternoon

**Context.** At 15:10 the staging workspace on Claude Platform was pointed at our Amazon S3 bucket through customer-owned storage, the Enterprise Frontier Safeguards (EFS, beta) feature that keeps a workspace's Sealed Safety Data in a bucket in our own cloud account. The workspace had no bucket before, and no other workspace writes to this one. The same change turned Anthropic Human Review off.

**Normal tonight, so no page is needed:**

- An empty `slab/` or `safeguards-data/slab/` prefix at first. A first bucket usually takes effect within 10 minutes and sometimes later. In that gap, the workspace's Sealed Safety Data might go to Anthropic-managed storage even though setup succeeded.
- A 503 error with the code `storage_not_ready` on Messages API requests to the workspace. On Claude Platform, wait a minute and try again.
- Anthropic Human Review still winding down. Turning it off can take up to 2 hours, so until about 17:10 Anthropic's review team might still review this workspace's data.

**Your job:**

1. Keep sending test requests that contain no sensitive data.
2. Write down the time that new objects start to arrive under either prefix.
3. Add 10 minutes to that time and allow only test requests until then. Anthropic's servers don't all pick up the change at once, so Sealed Safety Data might still go to Anthropic-managed storage in those minutes.
4. Release real traffic after that wait.

**Escalate** to our Anthropic account team if neither prefix shows a new object by 19:10, which is 4 hours after the change.